`SessionStart` and `SessionEnd` are the two per-session hook events in Claude Code, where a hook is a user-defined handler that runs automatically at a lifecycle point. `SessionStart` fires when a session begins, and it fires as well when a session resumes. `SessionEnd` fires when a session terminates. Together they mark the opening and the close of a Claude Code session.